# Choosing a Claude Code Action workflow by the work its prompt assigns

Claude Code Action, the GitHub action in `anthropics/claude-code-action`, comes with a solutions guide of complete example workflows. Each example has a prompt that spells out Claude's job, and those prompts show which example fits a given need.

**If new issues need sorting,** start from Issue Auto-Triage and Labeling. Its prompt has Claude decide whether an issue is a question, a feature request or a bug report, assign a priority of critical, high, medium or low, suggest fitting labels and check for duplicates. For an issue that looks like a duplicate, Claude is told to comment with a mention of the original.

**If API docs should follow code changes,** use Documentation Sync on API Changes. Here Claude is asked to examine what changed in src/api and src/routes, record new or changed endpoints in API.md, bring the OpenAPI spec up to date where needed, and revise example requests and responses. The prompt calls for standard REST API documentation format and for committing the updates to the PR branch.

**If pull requests in a sensitive repository need deep security analysis,** pick Security-Focused PR Reviews. Its OWASP Top 10 analysis covers broken authentication, broken access control, SQL injection, cross-site scripting (XSS), cross-site request forgery (CSRF), XML External Entities (XXE), sensitive data exposure, security misconfiguration, components with known vulnerabilities, and insufficient logging and monitoring. The same prompt goes past that list and asks Claude to look for server-side request forgery (SSRF), unsafe deserialization, insecure cryptographic practices, hardcoded secrets or credentials, and race conditions or TOCTOU issues.